A mid-conversation rollback can lose reasoning without any visible failure. Picture a Claude API conversation whose first turns ran on Claude Fable 5.1 and whose next turns ran on Claude Fable 5.2. The upgrade kept the earlier reasoning intact. If later turns return to the older model, the request succeeds, but the reasoning added after the upgrade is dropped. The cause is that Claude Fable 5.2's thinking blocks are unreadable to Claude Fable 5.1.